Priya's data team wants Opus 5.6, and she expected it to appear automatically because built-in models are switched on. Instead, requests return a 400 error saying the model `is not in the operator's model allowlist`.

The Claude apps gateway needs Opus 5.6 and Sonnet 5.6 listed explicitly, even with `auto_include_builtin_models` on. She follows three steps:

1. Run Claude Code v2.1.354 or later on the gateway server.
2. List the model by its built-in ID in the `models` block of `gateway.yaml`, ahead of older Opus or Sonnet entries.
3. Add it to any upstream's own model list or policy `availableModels` list that excludes it.

On Amazon Bedrock, step two looks like this:

```yaml
models:
  - id: claude-opus-5-6
    upstream_model:
      bedrock: us.anthropic.claude-opus-5-6
  - id: claude-opus-4-8
    upstream_model:
      bedrock: us.anthropic.claude-opus-4-8
```

The 400 error continues until the model is listed.